Figures in the Claude API's beta cost report (`/v1/organizations/analytics/cost`) are not final right away. Late events and reconciliation can alter them until roughly 7 days after the usage's calendar month ends, so October 1 values may shift until about November 7. The data is typically refreshed every 4 hours, and anything newer than the export behind a response is incomplete. That export's timestamp is `data_refreshed_at`; choosing an `ending_at` no later than it keeps results stable. A null timestamp with an empty `data` array means no export covers any of the range yet.